`read:claude_code_managed_settings` is the scope that an organization-level Admin API key needs in order to call `GET /v1/organizations/claude_code/managed_settings/rbac_group_default` on the Claude API. A key of that kind, carrying that scope, is the accepted credential for the endpoint, which retrieves the default Claude Code managed settings. The endpoint is in beta and serves Claude Enterprise organizations only.